After a worker crash on a self-hosted Claude Managed Agents environment, a cleanup run has two goals: pick up the work items the dead worker still holds a lease on, and exit when nothing is left in the queue. Each goal has its own option on the mid-level work poller. Finishing on an empty queue comes from `drain` (`Drain` in Go). Claiming the stranded items again comes from `reclaim_older_than_ms`, the Python name for what Go calls `ReclaimOlderThanMs`.